# Subagent tool access in the Claude Agent SDK

A subagent is a separate agent instance that the main agent in a Claude Agent SDK application spawns to handle a focused subtask. Each subagent definition has a `tools` field, in both the Python and TypeScript SDKs, and that field limits what the subagent can do.

There are two ways to treat the field. If the definition leaves `tools` out, the subagent has full access: it receives every tool available to subagents. If the definition lists tools, the subagent receives the tools on that list. One exception applies to the second case. A subagent with `memory` enabled also gets Read, Write, and Edit in addition to whatever the list names.

Four patterns cover common jobs:

| Job | `tools` value | Resulting ability |
| :- | :- | :- |
| Read-only analysis | `Read`, `Grep`, `Glob` | Examines code, but cannot modify or execute |
| Test execution | `Bash`, `Read`, `Grep` | Runs commands and analyzes their output |
| Code modification | `Read`, `Edit`, `Write`, `Grep`, `Glob` | Full read/write access, no command execution |
| Full access | Field omitted | Inherits the tools available to subagents |

The read-only pattern, `["Read", "Grep", "Glob"]`, suits a code reviewer or an architecture analyzer. It works by leaving out three tools: Edit and Write, so the subagent can't modify files, and Bash, so it can't run commands. Because `memory` adds Write and Edit back, a reviewer that must not edit files needs both the short list and `memory` left disabled.

The two middle rows divide capability in opposite ways. The test-execution set includes Bash but neither Edit nor Write, while the code-modification set includes Edit and Write but not Bash.